**When I fetch file metadata from the Claude API, do I pass the filename, like document.pdf? I tried reasoning it out from the URL and got confused.**

Pass the file's ID, not its name. Get File Metadata in the Claude API (`GET /v1/files/{file_id}`) has exactly one path parameter, `file_id`. It is a string, and its value is the ID of the File. A path parameter is a value written directly into the URL path, so the ID takes the place of `{file_id}`.

With an ID such as `file_011CNha8iCJcU1wXNR6q4V8w`, the request path becomes:

```
GET /v1/files/file_011CNha8iCJcU1wXNR6q4V8w
```

The name `document.pdf` is something you might get back, in the `filename` field of the response, while the lookup itself is keyed on `file_id`.